**Got `retries_exhausted` after a workflow run ended. Done or failed?**

*My Managed Agents session idled with this stop reason, and I can't tell whether the agent processed the results.*

You can't tell from that idle. In Claude Managed Agents (beta), `retries_exhausted` means the agent gave up on an error, and it can arrive before or after the agent read the ending notice, the off-stream message saying a dynamic workflow run finished. Don't count it as done.

Watch what the session does next. If it returns to `running` on its own, the agent is taking its turn on a notice, so wait for the next idle. If it doesn't, treat this as a failed agent turn. You then have two options: send a `user.message` so the agent can continue, or read each run's result from its `workflow_run.status_ended` event.